One permission row can give an RBAC Role in a Claude Enterprise organization nearly every product-feature entitlement at once. Two things stay outside it. Model-access entitlements are not included, and neither is `inference_hooks_inspection`, which requires a row of its own on the role. The blanket action with this reach is `capability_access_all`, carried by a grant on the `organization` resource. The Claude API reports it through List RBAC Role Permissions, a beta endpoint that is not offered to organizations outside Claude Enterprise.